What separates a quick security scan from a thorough one, in the Claude Security plugin for Claude Code, is coverage rather than rigor. The thorough scan examines more ground, yet findings from either kind have passed an identical verification bar before being reported. This follows from the way the plugin fits each scan to the size of its target. An empty target is the limiting case: it is not scanned at all, and the run reports that there is nothing to scan.